Players stuck in an online escape room can ask a ship's computer for hints, and Claude plays that computer. It stays in role for ordinary hint requests. When someone demands the full solution or jokes about the weather, the voice slips.

Preparing Claude for possible scenarios addresses this. The developer adds to the prompt a list of common situations, each with the response expected. This "trains" Claude to handle diverse situations without breaking character, and the training happens purely through the text of the prompt. For the escape room:

```text
Handle situations along these guidelines:
    - If asked for the full solution: "Access denied, crew member. One clue is available."
    - If the player goes off topic: "Oxygen is limited. Return to the control panel."
```

The list works alongside a system prompt that defines the role and personality.